**Does Claude search archived Outlook mail? Some old messages show up and others never do.**

That depends on which archive holds them. Claude's Microsoft 365 connector searches every folder in your primary Outlook mailbox, and the Archive folder there is included. It doesn't search the Online Archive, a separate mailbox also known as the In-Place Archive. Messages that a retention policy has moved into the Online Archive won't appear in Claude's results, which may explain the gap you're seeing.

You have two ways to work with one of those messages: move it back into a folder in your primary mailbox, or open it in Outlook and paste its content into your chat with Claude.